# One request, three Slack channels: a Claude Tag trace

Claude Tag Bundles hold domain entries (allow or block rules for hosts) and credentials. They are managed through the Claude Tag API, a beta for Claude Enterprise organizations only. This trace follows an HTTPS `GET` to `api.example.com` in an Anthropic-hosted environment, where Agent Proxy applies the entries.

Agent Proxy searches four levels and stops at the first one with a matching entry or credential:

1. Bundles on the Slack channel, including those applied to many channels by a claude.ai rule
2. Bundles on the channel's workspace
3. Bundles on your Slack defaults, which span all workspaces
4. Wider Bundles, such as your organization's

**#support.** A channel Bundle allows the host and a workspace Bundle blocks it. The search ends at level 1, so the request succeeds. It usually also picks up a matching credential from a wider level. A channel with channel-only access can't use workspace or wider credentials, so there it can go out without one.

**#sales.** The channel has no match. In its workspace, one Bundle blocks the host and another holds a matching credential. Block wins within a level, and the request is refused.

**#ops.** Nothing matches at any level. Normally the environment's network access setting then decides. However, if an allow entry at any level limits this host to certain methods or paths, such as `^/v2/` only, the unmatched request is refused. Entries for `*` and entries limited only by port don't cause that refusal.

One caution applies to all three traces. An entry with `read_only` set to `true` can have its own priority, which the API doesn't reveal, so its place in the order may differ from what its level suggests.